**Q: I need to ask eight different questions about one big report using Claude. What order of calls actually benefits from prompt caching?**

A: Send one question first, wait for its response, then send the other seven in parallel. A Claude prompt cache entry becomes available only after the first response starts, so requests sent before that point have no entry from it to read.

Timing matters on the other end as well. An entry has a 5-minute lifetime unless you set the 1-hour duration. The marker you use is `{"type": "ephemeral"}`, since `ephemeral` is the only supported cache type. Put the report at the start of the prompt and place the `cache_control` breakpoint on it, not on the question that changes with each request.